# Service accounts in the Claude API: endpoints and authentication

The Claude API beta reference groups its service account endpoints under `/v1/organizations/service_accounts`, and all of them share one authentication rule. A caller must present an OAuth access token that carries the `org:admin` scope. There are two ways to obtain such a token: running `ant auth login --scope org:admin`, or going through a workload identity federation rule. Admin API keys are not accepted by any of these endpoints.

The collection path handles creation and listing. `POST /v1/organizations/service_accounts` creates a service account, and `GET` on that path lists them.

Three operations act on one account, identified by `{service_account_id}`. A `GET` to `/v1/organizations/service_accounts/{service_account_id}` retrieves it, a `POST` to the same path updates it, and a `POST` to `/v1/organizations/service_accounts/{service_account_id}/archive` archives it.

A further three operations manage the workspaces attached to a service account:

```
POST   /v1/organizations/service_accounts/{service_account_id}/workspaces
GET    /v1/organizations/service_accounts/{service_account_id}/workspaces
DELETE /v1/organizations/service_accounts/{service_account_id}/workspaces/{workspace_id}
```

The first adds a workspace to the service account, the second lists the account's workspaces, and the third removes one of them.

The token rule also covers an endpoint outside this group. Remove Federation Rule Workspace, at `DELETE /v1/organizations/federation_rules/{federation_rule_id}/workspaces/{workspace_id}`, likewise needs the `org:admin` OAuth access token from either of the two origins above and refuses Admin API keys. Its path ends in `/workspaces/{workspace_id}`, just as the service account removal path does, but the parent resource is a federation rule.